Last week a solar-panel installer renamed its quoting repository. Colleagues still pull from the old address because the Git host forwards them, but the agent's session fails. A teammate suggests switching to an SSH key.

Neither the old address nor SSH works with a self-hosted Claude Managed Agents server. The server refuses redirects, including the one for a renamed repository, so the session needs the repository's current URL. SSH isn't supported, and Git LFS isn't supported either.

Authentication has one form. The Git host must accept HTTP Basic authentication in which the username is `x-access-token` and the password is the token. A host that rejects this combination can't be used, even if it appears in `git.allowed_hostnames`, the server's list of permitted Git hosts.

The installer's fix is to update the repository URL to the new name and keep using the token.